# Pre-Flight Checklist for a Preserved-Thinking Test Slice (Claude API, Raw HTTP)

Run through these items before replaying captured traffic against a Claude model with preserved thinking, the check that ties each `thinking` block to the history before it. The probe named here is the migration workflow's replay tool, which resends captured requests with enforcement on. The feature is in beta.

1. **The request has the measurement shape.**

```http
POST /v1/messages
anthropic-beta: thinking-binding-controls-2026-08-01

{"model": "<the target model>", "max_tokens": 4096,
 "thinking": {"type": "adaptive", "block_binding": {"prefix_mismatch_behavior": "drop_block"}},
 "system": ..., "tools": [...],
 "messages": [ ...the full history with thinking blocks replayed verbatim... ]}
```

2. **The compared prefix is untouched.** `system`, `tools` and `messages` match the capture. Only the header, `block_binding`, `max_tokens`, `stream`, `tool_choice` and thinking settings may differ.

3. **The field name is spelled `prefix_mismatch_behavior`.** Any other key inside `block_binding` is removed by the probe, which tells you the key it took out.

4. **No request pairs `block_binding` with `"disabled"` thinking.** Every Claude model answers that pairing with a 400.

5. **You expect the probe's own adjustments.** It prints each one:
   - `max_tokens` is capped.
   - `stream` is switched off unless you ask for it.
   - `tool_choice` becomes `none`.
   - `temperature` becomes 1, and `top_p` and `top_k` are removed.
   - The thinking type becomes `adaptive` when it was absent, `enabled`, `between_tools` or `disabled`.

The check's verdict is the same with or without these adjustments, so a printed change is no reason to discard a run.